Testing new file rules without refusing anyone's uploads involves a trade-off in Claude Enterprise's Inference hooks, where file checks are in beta. To go on blocking denied prompts and tool calls, leave **Mode** alone and have the AI security server answer `allow` to every file frame while recording its intended verdict. The risk is that failing file frames count toward the circuit breaker, whose trip halts prompt checks as well. The alternative gives up blocking for prompts, tool calls and files together, because it can't be limited to files: write down the present **Mode**, then select **Shadow mode**.